**Q: Google Analytics by Markifact shows "Verified" in the Claude marketplace. That's about Anthropic confirming who the developer is, right?**

Right. Verified is the developer tier shown on the Google Analytics by Markifact plugin, and the Claude marketplace explains the label in one sentence: "Verified plugins come from developers whose identity Anthropic has verified." The developer of this plugin is Markifact, so the tier tells you that Anthropic has verified Markifact's identity. As the marketplace words it, the thing being verified is who the developer is, which is why the label appears on the listing under the heading "Developer tier."